**Worked example: one actuals row through the backflush check**

In the Claude for Manufacturing plugin, the data-consolidate skill loads routings (the planned operations for a part, each with a work center and a setup and run standard) and actuals (the hours booked against an operation on a production work order). The figures below are illustrative.

Suppose a routing gives a run standard of 6 minutes per unit, and an actuals row for the same operation books 10 run hours against a quantity of 100.

**Units.** Each time is recorded in its source unit, read from the header or a unit column and never from the size of the number. The routing states minutes and the actuals state hours, so the skill flags both rows and writes no conversion into the dataset. An undeclared unit would be flagged the same way.

**Cell.** The work center is looked up in the `Machine classes` table of the Plant context (the plant's profile block), using the `Work centers` and `Cell` columns. If it is not listed, it is named and its cell stays null, with no guess from its name.

**Backflush check.** This check runs in code on every actuals row, and it may convert units for its own comparison, printing that it did. Here 10 hours ÷ 100 is 0.1 hours, or 6 minutes, which matches the standard within 1%. The row is therefore set to:

```
actuals_confidence: probable_standard
```

The flag is also set where two or more work orders for the same part and operation agree on run hours per unit within about 1%. Real shop time is not that tidy, while an ERP posting the standard is.

**Afterwards.** The row remains shown in the dataset. The figures that set the flag are printed, the report names `probable_standard` so the estimator can find it, and `quote-build` will not rank the row above a geometry-derived estimate.